An evidence-backed optimization plan and a checklist for review are what an advertiser can get once findings about a TikTok campaign have been verified. Within the plugin TikTok Ads Optimizer - Automations.app, found in the Claude marketplace on claude.com, converting verified findings into those two outputs falls to the skill named tiktok-ads-action-plan.